The funding-digest skill in the partner-built S&P Global plugin (anthropics/financial-services) builds its slide with the pptxgenjs library. It uses a 16:9 layout and adds five parts in order: a dark header bar, four stat cards (Total Raised, # Rounds, Avg Pre-Money, Largest Round), key takeaways with logos, a centered top deals table with Capital IQ links, and a footer. Shadows and repeated styles should come from factory functions, not shared objects, per the pptxgenjs pitfalls guidance.

```javascript
const pptxgen = require("pptxgenjs");
const pres = new pptxgen();
pres.layout = "LAYOUT_16x9";
pres.title = "Deal Flow Digest";

const slide = pres.addSlide();
const SLIDE_W = 13.33; // 16:9 slide width in inches

pres.writeFile({ fileName: "/home/claude/deal-flow-digest.pptx" });
```